**Q: So my team wants one of those bots that hops into a Zoom call and records or transcribes it, maybe does some AI work too. I've got the Zoom plugin for Claude installed. What combination of skills does it suggest?**

The plugin's `zoom-general` skill files this under Meeting Bots, meaning bots that join Zoom meetings for AI, transcription or recording. It calls for `meeting-sdk/linux` plus `zoom-rest-api`, and it marks `zoom-webhooks` as optional. The scenario links to `use-cases/meeting-bots.md`. The `zoom-general` skill is the cross-product reference in the partner-built Zoom plugin, which is kept in Anthropic's knowledge-work-plugins repository on GitHub.